Priya runs workplace technology and has been surveying staff to learn whether they use Claude for chatting, for coding or in the browser. On a Claude Enterprise plan, the legacy report `GET /v1/organizations/analytics/user_usage_report` answers this per user when it is called with `group_by[]=product` and a `read:analytics` key.

Without that grouping, `product` is null, and it can still be null when usage cannot be attributed to a known surface. Values include `chat`, `claude_code`, `cowork`, `office_agent`, `claude_in_chrome`, `claude_design`, `claude-tag` (Claude Tag, the Claude product in Slack), `chat_cowork_unified`, `claude_meetings`, `science` and `cc_security_autopatch` (work that Claude Security runs for the organization). Some unattributed usage is reported as "other". This report includes only usage attributed to a user account; `GET /v1/organizations/analytics/usage_report` with `group_by[]=product` shows all usage by product. New integrations should use `GET /v1/organizations/analytics/usage`.